A stockout, in the fictional runner-infra triage example of Anthropic's oncall-kit, is when the cloud provider is out of a machine type. Provider capacity errors on one instance type only, with the others fine, usually indicate one. Builds are then slow, not broken. The example calls this an "overcast" fact, as opposed to a stormy one, and says it is something to communicate rather than a bug to fix. A fallback instance type is proposed only if policy names one.